An engineer at a property-management company runs maintenance-scheduling agents on a self-hosted Claude Managed Agents server in Azure Kubernetes Service. She wants the server to reach Microsoft Foundry as an Azure identity, and she has been trying to feed Azure variables through the server chart without success.

The chart passes no Azure, AWS, or Google Cloud variables. On Kubernetes the server gets a cloud credential through the cloud's workload identity, set up like this:

1. Create a service account with your cloud's workload identity annotation. The chart's `values.yaml` names the annotation to use.
2. Set `server.serviceAccountName` to that service account's name.
3. On Azure Kubernetes Service only, also set `server.azureWorkloadIdentity` to `true`.

Steps 1 and 2 apply to AWS and Google Cloud too. Her cluster is on Azure, so she needs all three. She also leaves `ANTHROPIC_FOUNDRY_API_KEY` unset, so that the server gets a Microsoft Entra ID token.